"Can I make payroll?", "Cash forecast", "Close the books" and "1099s" are sample money requests that a business owner can put to Claude. Twelve skills cover finance: payroll-prep, plan-payroll, tax-prep, tax-season-organizer, close-month, month-end-prep, report-builder, report-pack, ap-processor, pay-the-bills, invoice-chase and cash-flow-snapshot. Together they make up the Finance group in Anthropic's Small Business plugin.